Exactly one kind of return justifies sending a read out a second time in the estate-and-tax-brief skill, part of Anthropic's Claude for Financial Advisors plugin. It arises because the `claude-for-financial-advisors:source-extract` subagent, which reads one system, is never the one to settle who a client household is. Instead it hands back candidate households, Claude shows them to the advisor, and that single read is dispatched again only after the advisor confirms the right one. The status that carries these candidates is `IDENTITY MISMATCH`.